# Test plan: a shared Messages API client wrapper for Claude Sonnet 5.6

A wrapper library that once served Claude Sonnet 4.6 carries defaults that deserve tests before Claude Sonnet 5.6 traffic reaches it.

**Test 1: no sampling fields leave the process.** Serialize a request and assert that `temperature`, `top_p`, and `top_k` are absent. Claude Sonnet 5.6 returns a 400 error for any of them, default values included. A live call on an API version before `2026-10-21` can hide the problem, because those versions object only to non-default values or to `temperature` paired with `top_p`. Callers steer through the prompt instead.

**Test 2: structured output failures are survivable.** Structured outputs supply a JSON schema for the reply. Simulate a 429 and a 529, which the API can return when it compiles that schema, and expect a retry. In Python and TypeScript, make `client.messages.parse()` raise a JSON error and expect the wrapper to catch it.

**Test 3: quiet streams stay open.** With structured outputs or strict tool use, streamed output comes in larger pieces. Insert a 30-second gap between events, the longest to expect, and confirm the idle timeout doesn't fire.

**Test 4: half-finished tool calls vanish.** Replay a stream whose tool call lacks `content_block_stop` and that closes with an `error` event. The call must be neither executed nor sent back.

**Test 5: block dropping is opt-in.** For a conversation with an unavoidable edit to earlier turns, expect the `thinking-binding-controls-2026-08-01` beta header and this object on every request until the conversation ends:

```json
{"type": "adaptive", "block_binding": {"prefix_mismatch_behavior": "drop_block"}}
```

That is the `thinking` value. It should stay off elsewhere, since dropping thinking blocks can raise output tokens.